An operations analyst set up several community-made add-ons for Claude some time ago and relies on them for weekly work. A colleague mentions that the place they came from is being shut down, and he wonders whether they will keep working.

They might not. If his plugins came from the marketplace in the GitHub repository anthropics/claude-plugins-community, its deprecation warning applies to him: "Plugins you installed from this marketplace may stop loading, so please install them again from there." The word "there" refers to claude.ai/plugins, where the README now tells people to find plugins. The repository is deprecated and will be archived and then deleted. His fix is to go to claude.ai/plugins and install each of those plugins again.